# What Counts as Evidence in a Deploy Incident

A green checkmark is only as good as the test behind it. The deploy-rollout triage reference in Anthropic's On-Call Kit (anthropics/oncall-kit), which guides Claude through stuck deploys and post-deploy regressions, sets out several rules about when an observation can be trusted. Its illustrations come from a fictional incident involving a silent deploy-status webhook.

The first rule concerns entry points. An end-to-end (e2e) test has to enter the pipeline at the same door that production traffic uses. In the example, every earlier e2e test injected a payload downstream of the sender because triggering a real deploy was inconvenient, so the sender was never exercised, and three separate "verified" claims traced back to those tests. A team that cannot trigger the real sender should record a known coverage gap instead of a pass.

A second rule covers impossible results. When evidence says something that cannot be true, the measuring tool is the first suspect. The example's code search skipped a file without warning after mistaking it for binary; reading the file at a pinned commit SHA showed the code had been there throughout.

Confirmation of a fix has its own rule: use the tools that found the bug, because "A different tool verifying is a different claim." The fictional team therefore proved its webhook grant with a real deploy, started from the true entry point and watched all the way into the channel, and did not rely on a unit test of the grant.

Detection is the last piece. The silent feed was first spotted by a person six days in, so the example closes with a starter alert that fires when the feed is quiet for over 24 hours while deploys continue, handing the next regression to a rule rather than to chance.